Claude Code is Anthropic's agentic coding tool, meaning it executes whole development tasks autonomously instead of suggesting snippets. Anthropic's article "What are the key benefits of transitioning to agentic coding for software development?" says it particularly shines at keeping large changes consistent. In a refactor of a data model that touches dozens of files, the article says, Claude Code ensures that every reference updates correctly, all type definitions align, database migrations handle edge cases, and tests cover the new structure. Anthropic adds that this systematic approach catches subtle issues that might escape initial review but cause production problems later.